A freelance developer is building a Zoom integration for a client and has to decide which permissions the app should request. She knows which API calls she wants to make but not which permission goes with each one.

The partner-built Zoom plugin for Claude, in the GitHub repository anthropics/knowledge-work-plugins, has a lookup file for this. Inside the plugin's oauth skill, `skills/oauth/references/classic-scopes.md` lists Zoom's classic OAuth scopes, the named permissions an app asks for. Each entry gives the scope name, a short description and its associated APIs, grouped under headings such as Contacts, Dashboard and Device. The file cites https://developers.zoom.us/docs/integrations/oauth-scopes/ as its origin.

She can search the file for an API name, such as List devices, and read off the scopes it appears under. The plugin's `/setup-zoom-oauth` workflow covers choosing the auth model, scopes and redirect flow.